Once a learner has worked through Next Token Prediction, Knowledge, Working Memory and Steerability in Claude Academy's "AI Capabilities and Limitations" course, two more lessons remain. "When Properties Collide" comes first and "Next Steps" follows it. Both appear in the course outline under the section heading "Putting it all together and next steps".